**Q: A coworker told me Dispatch is gone from Claude Cowork. Is that true, and how do I hand off tasks from my phone now?**

Your coworker is right. An update from Anthropic dated December 11, 2026 says that Dispatch in Claude Cowork is retired. Dispatch was the feature that let you assign Claude a task from your phone and pick up the finished work on your computer. The same update says that Claude Cowork can now run in the cloud, which means you can start tasks and check on them from web, desktop or mobile. The retirement notice names Dispatch in Claude Cowork specifically.